An energy company's backup tool queues file downloads from claude.ai chats. To save a column, the developer stores bare identifiers and guesses each file's type from the first letters, which sends a spreadsheet Claude generated down the path meant for uploads.

Prefixes are not a reliable router in the Compliance API, available to Claude Enterprise organizations. In a Get chat messages response, `generated_files` (files the assistant created through tool use) can contain both of these IDs:

```text
claude_gen_file_01TbR8wAcCeFhJkLnPqStUvX
claude_file_01Qm7RzKdTgWnYbVx3HcLpE5
```

The second starts the same way as an upload in the `files` array, such as `claude_file_01UaT9wBcDfGhJkLmNpQrSv7`. For downloading content or getting metadata, treat IDs as opaque strings and pick the endpoint by where the ID came from. The queue should record the originating array next to each ID. The prefix matters in one case only: deleting files that Claude gave a user.